# Reading Anthropic's tool use pricing table from both ends

The Claude API adds a system prompt to requests that use `tools`, and Anthropic lists its size per model in two columns. The first applies when `tool_choice` is `auto` or `none`, the second when it is `any` or `tool`. All counts assume that at least one tool is provided. A few landmarks make the range easy to remember.

| Landmark | Models | auto, none | any, tool |
| :-- | :-- | :-- | :-- |
| Floor | Claude Opus 5.6, Claude Sonnet 5.6 | 285 | not listed |
| One above the floor | Claude Opus 5.5, Claude Sonnet 5.5 | 286 | not listed |
| Narrowest gap | Claude Opus 4.1, Claude Opus 4, Claude Sonnet 4 | 313 | 315 |
| Matched pair | Claude Opus 4.6, Claude Sonnet 4.6 | 497 | 589 |
| Ceiling | Claude Opus 4.7 | 675 | 804 |

From floor to ceiling, the first column spans 390 tokens. Claude Opus 4.7 tops both columns, and its two figures lie 129 tokens apart. On Claude Opus 4.6 and Claude Sonnet 4.6 the distance is 92 tokens. For Claude Opus 4.1, Claude Opus 4 and Claude Sonnet 4 it is only 2, so `tool_choice` hardly matters to their overhead.

The blank cells deserve care. No `any`/`tool` count is given for Claude Opus 5.6, Claude Sonnet 5.6, Claude Opus 5.5 or Claude Sonnet 5.5, and the gaps on other models differ too much to supply one.

The three models in the 313 row are marked retired, a label that still allows availability on other cloud platforms. All three remain on Claude Models on Google Cloud (Google managed), and Claude Opus 4.1 remains on Bedrock as well.